**Q: Where does Claude Desktop show that HIPAA is on? I'm on a Mac and the title bar has nothing.**

Look in the account menu, which shows a **HIPAA configured** label once the Primary Owner has applied your organization's HIPAA configuration. Quit Claude Desktop and open it again before you look, because the restart comes first in the check.

The title bar is a second location, with two conditions. It shows the label for members who don't have unified Claude, and on a Mac you have to open the sidebar to see it there. An empty title bar can therefore mean that your sidebar is closed or that you have unified Claude. The same label appears under the unified HIPAA configuration and under the earlier one for Claude Code (local mode) and Cowork (local mode).